Homeowners describe their yards in a landscaping app and receive a planting plan. The app runs on Claude Opus 5.6, and the founder wants a smaller bill and shorter waits without giving up room for long conversations.

Claude Sonnet 5.6 is the model to evaluate. Its base price is $2 for input and $10 for output per million tokens, half of the $4 and $20 charged for Claude Opus 5.6. A month with 10 million input and 2 million output tokens comes to $40 instead of $80. Its comparative latency, a ranking relative to the current lineup, is Fast, while Opus 5.6 is Moderate.

Several specifications stay identical after a switch: a 1M-token context window, 128K tokens of max output, adaptive thinking that is always on, an effort parameter defaulting to `medium` on the Claude API, and a reliable knowledge cutoff of October 2026.